**Q: What error does Anthropic's Rust SDK give for an API error code it has never seen? And can I hand-write one for it?**

It gives the error for the response's HTTP status. According to the CLAUDE.md contributor guide in the anthropic-sdk-rust repository, generated code maps a response to an error by its HTTP status and, where the spec declares error codes, by its code. A code that this version of the SDK doesn't know gets the error for its status.

You should not hand-write one. The guide says the error for a status or a code is generated from the spec, so a new one is a spec change. Contributors are told to leave the mapping to the generated code.